**Planning our MCP tunnel rollout. What do we have to decide before installing anything?**

Settle two things for MCP tunnels on Claude Platform (research preview), which connect a workspace to your private Model Context Protocol servers.

The first is the deployment target. Use the Anthropic Helm chart on Kubernetes, and use Docker Compose for a single host or for local testing.

The second is how setup authenticates. Programmatic access through Workload Identity Federation suits teams with an OIDC identity provider, such as cloud IAM, SPIFFE or a Kubernetes cluster. Manual credentials suit teams without one, or anyone who is testing.

A team with a production cluster would pick Helm with programmatic access, for example, while a developer experimenting on one machine could pair Docker Compose with manual credentials.